**Is an MCP extension basically a waiting room for the core spec? I figured they all get merged in eventually.**

Only some do. SEP-2133, the Model Context Protocol extensions proposal created 2025-01-21 (status Final), treats promotion as optional: an extension MAY eventually become a core protocol feature. When that happens, it SHOULD be handled as a Standards Track SEP with a separate core maintainer review.

Not all extensions are suitable for the core protocol. An industry-specific extension is the typical example, and extensions like that may stay extensions indefinitely. SEP-2133 is preserved as the design that was accepted, so the current MCP specification is the authority on later changes.